A bookstore chain is planning next quarter's engineering work. Its shelf-talker generator runs on Claude Opus 4.5, an archived newsletter script names Claude Sonnet 4.5, and both supply the first words of Claude's answer. The lead assumes that upgrading means swapping model names.

The job is larger. On Anthropic-operated platforms, Claude Opus 4.5 is deprecated and Claude Sonnet 4.5 is retired, and all requests to a retired model fail. Partner-operated platforms set retirement schedules of their own, so status has to be checked for the platform the chain actually uses.

Both scripts also rely on a prefill, which is an `assistant` message placed last in `messages` in a Claude Messages API request. The recommended replacements for these two models don't accept one. The plan should include ending `messages` with a `user` message and moving the format rules into the system prompt, or into structured outputs for schema-bound JSON.